**Timeline: rollout of redesigned Claude projects, as Anthropic described it at launch**

**Before the redesign.** Anthropic says that managing multiple sessions across a build meant users had to divide the work themselves, juggle handoffs and stitch the results back together.

**September 17, 2026.** Anthropic announced redesigned projects in an article titled "Projects redesigned: from folder to conversation." They became available that day in beta in Claude Code. Access went to select subscribers on the Claude Pro and Max plans who use cloud sessions in Claude Code and have no existing projects on the web or desktop. A waitlist was open to Pro and Max subscribers without access. At this point threads, the parts of a project that do the work, ran in the cloud.

**The coming week.** Anthropic said it would expand access to more Claude Code users on Pro and Max plans.

**After that.** Updated projects across all of Claude, and on Team and Enterprise plans, were to follow the Pro and Max expansion in Claude Code.

**As the rollout reaches chat and Cowork.** Existing projects on Pro and Max plans would keep working as they had before. Anthropic said it would upgrade them as the rollout expands to chat and Cowork.

**"Very soon."** Anthropic said at launch that running threads on the user's own machine, alongside local tools and code and behind the user's network, was "coming very soon."